The Supplemental Anthropic Interviewer Privacy Policy lists improving the Services and conducting research as two purposes, one excluding model training and one including it. Both concern Study Participation Data, the responses, metadata and account data collected from participants in Anthropic studies, surveys, or interviews. Both rest on identical legal bases: consent (where requested at the point of collection), scientific research, and legitimate interests.